Paying for a Claude API request yourself, by setting `bill_to` to `self` in the `billing_policy` body field or by omitting that field, isn't open to every developer who has linked customers. Anthropic may have limited a developer's organization to billing customers, and an organization in that state can't cover requests on its own account. This restriction is part of Linked billing, the beta feature where customers pay through their own Claude organizations.